Creating state in one tool call and configuring it in a second costs an extra round-trip and leaves a gap in which the state is only partly set up.

```text
create_context()
set_cluster(ctx, "staging")
```

Passing the setting at creation removes both problems.

```text
create_context(cluster="staging")
```

This is why the non-normative guidance in SEP-2567, the MCP (Model Context Protocol) proposal created on 2026-03-11, advises giving parameters to creation tools, the tools that return a state handle for later calls to reference.